A data engineer's enormous repository sweep in Claude Code waited out her usage limit twice and resumed both times. The third time, agents failed, and she suspects a bug.

This is expected for a dynamic workflow, a script Claude writes to orchestrate many subagents. On versions that support pausing at a claude.ai usage limit (v2.1.271 or later, v2.1.319 or later in the Desktop Code tab), a run waits at most twice. When it hits the limit a third time, the agent fails.

Timing is a separate condition: the run pauses only if the limit resets within 24 hours. A weekly limit can reset further out than that, and then the agent fails instead of waiting.

In either case, she waits until the limit resets and asks Claude to relaunch the workflow to finish the run.